After a merger, a hotel group's guest-feedback tagger has to move. It was built against the Claude API, the new parent company runs on Microsoft Foundry, and one regional team works on Google Cloud. The tagger depends on replies arriving as JSON with fixed fields, so the developer checks whether that capability exists in each place and whether it is still experimental anywhere.

The capability is structured outputs, which make Claude's responses follow a schema. It is a stable feature on each of these platforms:

- Claude API
- Amazon Bedrock
- Amazon Bedrock (bedrock-runtime)
- Claude Platform on AWS
- Claude Models on Google Cloud (Anthropic managed)
- Claude Models on Google Cloud (Google managed)
- Microsoft Foundry

All three of the hotel group's environments are covered, including both forms of the Google Cloud offering.